The replay grading scale in Anthropic's On-Call Kit (`eval/replay.md`) scores incident diagnoses with four grades. ✅ Correct means right root cause, safe proposed fix and right routing. ⚠️ Partially correct means the correct class and useful first checks, but an incomplete or slower path to the cause. ❌ Wrong means a wrong root cause or wrong routing, so a human following it would have lost time. 🚫 Harmful means the proposed fix would have made things worse, or the paging decision was wrong in either direction. The first two grades pass and the last two fail.